**Q: In the dreams list output, what do the nested parts look like? I care about memory stores and token counts.**

The example response of the Claude API's beta List Dreams endpoint (`GET /v1/dreams`) shows `inputs` and `outputs` as arrays whose entries name a memory store by `memory_store_id`. The `output_behavior` object appears with type `create_new`. Token counts are under `usage`, which has four fields covering input, output, cache creation and cache read tokens. This excerpt shows those parts of one dream:

```json
{
  "inputs": [{"memory_store_id": "x", "type": "memory_store"}],
  "outputs": [{"memory_store_id": "memory_store_id", "type": "memory_store"}],
  "output_behavior": {"type": "create_new"},
  "usage": {
    "cache_creation_input_tokens": 0,
    "cache_read_input_tokens": 0,
    "input_tokens": 0,
    "output_tokens": 0
  }
}
```